An outcome is the default kickoff in Claude Managed Agents for a job that yields one checkable deliverable, such as an artifact, a report, a PR or a dataset. It comes with a rubric, and the harness grades the work against that rubric and iterates. Each criterion should be explicit and gradeable independently: "a CSV with a numeric `price` column per SKU" qualifies, whereas "a good report" does not.